The cold-start-interview skill of the commercial-legal plugin, in Anthropic's claude-for-legal repository, checks for an existing negotiation playbook, contract standards document or fallback positions memo before asking any playbook questions. It prefers one set at the team or department level, which becomes the baseline, with personal overrides asked about separately. If a document is shared, Claude is told to read it, extract positions for each category and ask only about gaps. A playbook covering both sales-side and purchasing-side is split into the two subsections at write time.